**Fixed proxy or PAC script: choosing a pinning key for Claude Desktop on 3P**

Claude Desktop on 3P (1.44121.1 or later) can override the OS proxy with either of two managed keys. They differ in routing and in what happens when something breaks.

*Choose `egressProxyUrl` when one proxy serves everything.* The value is an `http://` or `https://` address like `http://proxy.example.com:8080`. The app routes through it, the agent (the Claude Code engine) receives it as `HTTPS_PROXY` and `HTTP_PROXY` in all sessions, and on macOS and Windows so do commands in the sandboxed shell. Loopback and `.local` destinations bypass it. If the proxy can't be reached, requests fail; the app makes no direct attempt.

*Choose `egressProxyPacUrl` when hosts need different routes.* It points to a proxy auto-configuration script by `http://` or `https://` URL, for example `http://wpad.example.com/proxy.pac`. The app evaluates it per request, as does the sandboxed shell on macOS and Windows using a copy it gets at sandbox start. The agent is limited to the single proxy returned for your inference endpoint.

A pinned script has several paths that end in direct connections:

- When the script can't be downloaded, the app goes direct and the agent has no proxy.
- In Claude Desktop 20.24353.0 or later, an answer slower than 2 seconds makes new sessions reuse a proxy the script named earlier for the inference endpoint, and requests fail if that proxy blocks the endpoint. A session that starts before any proxy has been named connects directly.
- A session can also go direct if the script allows `DIRECT` and the proxy accepts no connection.

If an unnoticed switch to direct traffic is unacceptable, pair `egressProxyPacUrl` with network-layer egress rules.